Beta feature names on the Claude API typically take the form `feature-name-YYYY-MM-DD`, which is words joined by hyphens and closed by a year, month and day. The context editing beta has the name `context-management-2025-06-27`. Such a name switches on an experimental feature when it travels in the `anthropic-beta` request header:

```http
anthropic-beta: context-management-2025-06-27
```

The SDK's `betas` parameter accepts the same string and sends the header for you. The pattern is typical and not universal, so each feature's documented name is the one to use.